**Why not drop `fallbacks` after the first refusal?**

Once a conversation on the Claude API has been refused by one model and answered by another, the first model is likely to decline again, and some declined attempts are billed. Leaving `fallbacks` in the requests for later turns avoids paying for that repeat attempt, because the first model gets skipped and a skipped attempt carries no charge. In server-side fallback, which is a beta feature, this skipping of the first model is called sticky routing.